**Working directory, Files API and `/mnt/memory`**

The sandbox's working directory and the Files API are the two routes by which data enters and leaves a session on a self-hosted Claude Managed Agents server. `/mnt/memory` serves another purpose, which is agent memory kept across sessions. When you run your own workers, the machines or containers that execute the agent's tools, provide that directory and make it writable.